Looking for the place to put an MCP (Model Context Protocol) server's credentials while defining an agent in Claude Managed Agents (beta)? The agent is the wrong object. Its server declaration covers only the type, a name and the URL. The credentials matching that URL go in a vault, and each session that needs them attaches the vault. The Python SDK expresses this with the `vault_ids` parameter.

```python
session = client.beta.sessions.create(
    agent=agent.id,  # declares the server in mcp_servers, without credentials
    environment_id=environment.id,
    async_tools={"type": "enabled"},
    vault_ids=[vault.id],
)
```